After a violation made up of one incident or a series of actions, a member of the Claude Code Action community can be warned of consequences for continuing and told to avoid the people involved for a specified period. That means no contact in community spaces or in external channels such as social media, and no unsolicited interaction with those who enforce the rules. Breaking these terms may bring a ban, either temporary or permanent. The Code of Conduct in Anthropic's anthropics/claude-code-action repository lists this as its second level, Warning.